**Q: Which role carries small live updates, like a new git branch or something the user typed while tools were running? System, I assume?**

Both go in the user message. On Claude models with preserved thinking, such as Claude Sonnet 5.6, words your user types during a tool loop are added to the user message. A changed value such as the date or current branch gets its own text block in the user message you're about to send, placed after any tool results:

```json
{
  "role": "user",
  "content": [
    { "type": "text", "text": "Environment update: the current branch is now release-2." },
    { "type": "text", "text": "Run the tests again." }
  ]
}
```

Nothing earlier in the conversation changes, so Claude's previous thinking stays valid. State the value only when it changes, and leave that block in place afterward.